A student named Femi asks Claude Code to open a file in his thesis repository, and instead of the contents Claude gets a tool result starting:

```text
Refusing to read /path/to/file: its symlink resolution changed after permission was checked
```

He had allowed that location, so he suspects a bug. This is a deliberate second check. Claude Code first tests a path against its permission rules, then confirms where the path resolves once more at the moment the tool opens the file or begins a search. If it can't confirm that the path still leads to the approved location, it refuses the read, write or search rather than follow it.

Usually Femi has nothing to fix: Claude receives the refusal as the tool result, and the operation doesn't run. Versions before v2.1.251 repeated this check only for file writes, not for reads or searches.